**Which URL arguments do I fill in after generating Anthropic config?**

*Hello! Before I import our agents and vault credentials into Terraform, a colleague warned me that some endpoints won't appear in the generated file. Is that a bug, and which ones should I have ready?*

It's expected behavior. The Anthropic Terraform provider treats URLs as sensitive, so the configuration that `terraform plan -generate-config-out=generated.tf` writes leaves them `null`.

Have the real values ready for these places:

* the URLs in each agent's `mcp_servers`
* `mcp_server_url` on vault credentials
* `token_endpoint` on vault credentials

Enter them in `generated.tf`. Run `terraform plan` afterward to check the result, and finish the import with `terraform apply`.